# Design Note: Grading a Code Generation Prompt

**Goal.** Decide how to tell whether a prompt that asks Claude for Python, JSON or regex is producing good outputs. The approach follows Claude Academy's Claude with Amazon Bedrock course, in which a grader is whatever scores an output during a prompt evaluation.

**Order of work.** No grader gets implemented until the evaluation criteria are clear. This design adopts the course's three example criteria for code generation:

- *Format.* The response contains only Python, JSON or regex, with no explanation.
- *Valid Syntax.* The code that is produced has valid syntax.
- *Task Following.* The response directly addresses the user's task, and its code is accurate.

**Assignment of graders.** Format and valid syntax go to a code grader, which evaluates output programmatically with custom logic. Both criteria work well with that type. Task following goes to a model grader, in which another AI model assesses the output, because the flexibility of a model grader makes it the better match for this criterion.

**What the model grader involves.** Grading this way means an additional API request to evaluate the original output. In return, the technique can cover more than task following. Safety, helpfulness, completeness, quality of instruction following and response quality can all be assessed by a model grader if the criteria grow later.

**Known limitation.** Some inconsistency is possible in a model grader's judgments. The design accepts this because the grader still supplies a starting point for measuring the prompt and improving it in a systematic way.